An event planner needs a wide seating chart printed sideways, with one-inch edges and numbered pages, from a script that writes Word files. In the `docx` JavaScript library these settings belong in a section's `properties.page`, as the resume-generator demo's `docx-js.md` tutorial (anthropics/claude-agent-sdk-demos) shows:

```javascript
const doc = new Document({
  sections: [{
    properties: {
      page: {
        margin: { top: 1440, right: 1440, bottom: 1440, left: 1440 },
        size: { orientation: PageOrientation.LANDSCAPE },
        pageNumbers: { start: 1, formatType: "decimal" }
      }
    },
    children: [/* content */]
  }]
});
```

Margins are in DXA, twentieths of a point, where 1440 equals 1 inch. `PageOrientation.LANDSCAPE` turns the page sideways. `pageNumbers` sets the starting number and the style; besides "decimal", `formatType` accepts "upperRoman", "lowerRoman", "upperLetter" or "lowerLetter".